After hand-editing his settings file one evening, Marcus, a freelance web developer, found that old Claude Code transcripts had stopped disappearing from `~/.claude`. He had left a stray comma in the JSON.

Claude Code's retention sweep is the cleanup that deletes session files older than `cleanupPeriodDays` (30 days by default). When Claude Code can't safely determine the retention period, it pauses the sweep, and the `retention_sweep` event reports why.

Marcus can run `/status` in a session to confirm the problem. It shows a warning in two cases:

* A settings file can't be read or parsed.
* There are settings errors while `cleanupPeriodDays` or `desktopSessionCleanupPeriodDays` is set.

His broken file falls under the first case. The warning stays in `/status` until he fixes the cause, which for him means repairing the JSON so that the file parses.